**Computed HMAC never matches? Check two things**

A developer whose computed HMAC disagrees with the header on genuine Inference hooks traffic (Claude Enterprise only) should look at what was hashed and how the key was derived. If the AI security server, the HTTPS service returning verdicts, hashed JSON that it had parsed or re-encoded, it must switch to the raw bytes received. If it decoded the key URL-safely, the bytes are wrong for any secret containing `+` or `/`, which covers most secrets. Standard-alphabet base64 is what encodes both the `webhook-signature` values and the signing secret that follows the `whsec_` prefix.